**Reply to a feature request: "Enable the top effort tier and the orchestration flag"**

Thanks for the ticket about making our Claude API research agent more thorough. Two things that it asks for don't exist, but the behavior that you want can be built.

First, there is no concealed effort tier. The values on the Effort documentation page are the complete set, with nothing above them to unlock. Anthropic's Python example for this pattern uses a documented value:

```python
MODEL = "claude-opus-5-6"
EFFORT = "xhigh"
```

The example sends that value at the top level of every request, and effort set there needs no beta header, so we have none to add for it.

Second, orchestration is not a flag. An orchestration mode is a session-level switch that we would assemble from three documented pieces:

- the effort value shown above;
- mid-conversation system messages that tell the model the mode is active, provided our model and platform support them;
- a tool description granting standing consent, which means the model may author and run a multiagent workflow without asking each time while the mode is on.

Together these give the model permission for the whole session to scout each substantive request itself and then fan the work out to parallel subagents by default. The extra thoroughness comes from the reminders and the consent, layered on `xhigh`.

Before we schedule it, please list the jobs that need it. A single request may spawn many subagent conversations, which multiplies token usage, so I'd enable the mode only for work that is worth that cost.